**Briefing: Claude Code local reviews and REVIEW.md**

Anthropic's claude.com changelog carried an entry on Nov 30, 2026 titled "Local code reviews in Claude Code now follow REVIEW.md." It announced that these reviews now apply the review instructions a team has written down for its own repository.

**The file.** REVIEW.md is where a team keeps its review instructions. The copy that local reviews follow is identified in two ways: it is the root REVIEW.md, at the top level of the repository, and it is on the repository's default branch.

**What the review takes from it.** The changelog names three kinds of instruction:

- severity guidance
- skipped paths
- extra checks

Anthropic's stated purpose is that local reviews check for what the team cares about. The illustration beside the entry shows the review command next to a REVIEW.md file that caps Nits per review.

**How a review begins.** A user starts one by running this command in Claude Code:

```
/code-review
```

**Availability.** The `/code-review` command works on any plan that includes Claude Code. The version requirement is separate from the plan: the user needs Claude Code 2.1.333 or later.